**Q: A teammate handed me a grep with `at capacity` in it for our Claude Enterprise MCP tunnel. Am I hoping to see that phrase or not?**

You're hoping not to. The command searches the tunnel client's log of a Docker Compose install for one good sign and one bad sign:

```bash
docker compose logs tunnel-client | grep -E "relay authenticated|at capacity"
```

On a healthy install, the output has `relay authenticated` lines, which show that Anthropic accepted the connect token and list your route names. It has no `at capacity` line. Any other output calls for the procedure for checking an MCP tunnel. A clean result still leaves the domain and certificate unproven until a tool call succeeds.